Code that detects a model switch only by scanning `content` for a `fallback` block misses some turns under the Claude API's server-side fallback beta. On those turns a fallback model served the request with no such block, and `usage.iterations` shows `fallback_message` with nothing for the model that was requested. The reason is that an earlier turn was answered by a fallback model, so the conversation's later requests that set `fallbacks` are sent directly there. This behavior is named sticky routing.